An on-call bot for an engineering team connects to GitHub, Slack, Sentry, Grafana and Splunk. Its developer notices that a large part of the context window is occupied before the first incident question is even read, leaving less room for logs and stack traces.

This is context bloat, and Claude Platform's tool search tool addresses it. A typical multiserver setup with those five services can consume about 55k tokens in tool definitions before Claude does any work. Tool search typically reduces that by over 85 percent, because Claude loads only the 3–5 tools that a given request needs.

The change to the Claude API request is small. The developer adds `tool_search_tool_regex_20251119` or `tool_search_tool_bm25_20251119` to `tools`, keeps sending every definition, and sets `defer_loading: true` on those that should stay out of context until discovered. It requires a Claude 4.5 or later model.